Halfway through comparing suppliers, a procurement agent at a furniture retailer goes quiet. It runs on Claude Managed Agents, and the developer had limited what each run may cost. She assumes the work is lost and prepares to start over.

The stop reason tells her what happened. A session budget is a platform-enforced dollar cap on one session's list cost, covering tokens, web searches, and session running time. When a session reaches that cap, it pauses with `stop_reason: budget_reached`. The pause can come a fraction past the cap, so the spend may be slightly above the figure she set. To continue, she raises the session's budget, which resumes it. The amount is in cents: moving from "500" to "800" lifts the cap from $5 to $8. Her application can watch for `budget_reached` and ask a buyer whether the comparison deserves more money.